A stargazing planner raises Claude's effort before computing a night's observing schedule, using a `role: "system"` message with empty `content` and only `output_config.effort` (per-message effort, in beta). That message sits after Claude's last text reply. A colleague adds a second system message beside it, "Cloud cover is now 80 percent," and requests start returning 400 errors.

The Claude Messages API evaluates consecutive `system` messages as a group. Alone, an effort-only message may follow any turn as long as it comes after everything already sent. Beside a message with content, it inherits the content rule: directly after a `user` turn (or an `assistant` turn ending in a server tool result), then either the end of `messages` or an `assistant` turn.

Sending both system messages right after the stargazer's next `user` message, at the end of the array, satisfies that rule.